The Enable group mapping table in Claude Enterprise is located at Organization settings → Organization and access → User provisioning → SCIM directory sync. For organizations that use SCIM and are migrating from Standard and Premium seats to usage-based Claude Enterprise seats, admins should make sure this table lists every group that needs seats under the new consumption model.